A veterinary clinic's appointment software, written in Go, has sent lab result PDFs to Claude since last year. Its maintainer is tidying the code and finds the string `files-api-2025-04-14` attached to every upload request, and wonders whether it still belongs there.

That string is the beta header that older code used for the Claude API's Files API, the feature that lets a program upload a file and refer to it later by ID. The Files API is now out of beta. In the Claude API Go SDK, uploads go through `client.Files`, and no beta header is sent. The maintainer should first check which SDK version the project uses, because this path requires Go SDK version 1.65.0 or later. Once on a qualifying version, the header can be dropped and the uploads moved to `client.Files.Upload`.